Fairness of the judge and correctness of the ground truth both need confirming before an eval can steer changes to a Claude-powered app. The evidence sits in the baseline's worst results. For a few of the lowest scorers, read what the model really produced, then how the judge reasoned about it, then what value the eval expected. In the `/claude-api hillclimb` workflow this three-way reading is the grading spot-check, and it must be done before the first round.